**Q: Is there a way to have Claude help me get ready for what's coming up, based on my calendar? I'm not sure what that feature would even be called.**

The product you want is Claude in Chrome, which can be used to prepare and plan based on your calendar. On Claude Academy the example is called "Prepare and plan from your calendar," and it is listed as a 10-minute use case. You can reach it from academy.claude.com/use-cases, where Claude in Chrome entries are placed under "More ways to use Claude," the heading that follows Claude.ai and Claude Cowork.